According to the `submit-solution` skill in anthropics/cwc-workshops, the pull request that a StockPilot workshop attendee opens has two jobs. It is how facilitators see what approaches people took when they decomposed the workshop's starter agent, and its description "doubles as the workshop feedback form." The skill is a set of instructions that Claude follows to help the attendee package `agents/starter/agent.py` and open that pull request.